**Am I right that HubSpot's account people used to personalize their outreach only for the biggest customers, because it took so long?**

Yes, that matches what Sarah Caruthers, Senior Customer Success Manager at HubSpot, said about her work before Claude. In her words: "It would take me an hour, maybe even more, to create personalized content for a customer. I had to reserve that personalization for key customers rather than applying it to my full book of business." According to the HubSpot case study, customer success managers who once spent hours on personalized follow-ups now generate them in minutes with Claude, which frees time for deeper strategic conversations.